A real, well-formed organization UUID can still be refused when reading Security posture results through the Compliance API. That happens if the key was made for a single organization and the request names another, if the organization sits under some other parent, or if the ID is the parent's itself. Malformed values, unknown IDs and deleted organizations are turned away identically. In each case the `organization_id` in `GET /v1/compliance/organizations/{organization_id}/security_posture` draws a 404 `not_found_error`.